**Scores and telemetry: two kinds of evidence from a Claude eval run**

Cutting the cost of a Claude application with an eval often takes the form of a walk over a grid. Each *cell* pairs one Claude model with one effort level, and each probe runs the eval on a cell and compares the result with a *quality floor*, the minimum acceptable score. Four honesty rules govern every probe:

1. A single run is pass/fail evidence and does not rank cells.
2. A step to higher effort earns credit only once the effort dial is shown to be alive.
3. Cost readings count as cache-cold.
4. The billing basis of the cell is stated.

The first two rules rest on a distinction between what a run scores and what a run does. Scores are noisy. On one recorded small-set eval, sampling alone moved a pass by about 8 points, with ±6 across repeats. Two cells that were each run once and finished a few points apart have therefore shown only whether each cleared the floor.

Telemetry holds up better. Realized thinking tokens, output tokens and tool rounds, all taken per case, are honest signals even from one pass.

Thinking tokens carry a second duty, because they test the dial. Suppose a probe raises effort on the same model and the thinking tokens actually produced stay where they were. The dial is then *dead* for that model family: the setting changed and the work did not. Every cell further toward high effort in that row is the same cell at a higher price, so the row counts as exhausted. A score that drifted up slightly on such a step is a small single-run delta and gives no reason to continue.